Reads, writes, and data egress on your bucket appear on your cloud provider's bill, along with the rest of your normal storage costs. Anthropic adds no fee for the offering that writes to that bucket, and Claude API prices, rate limits, and the way models behave stay as they were. That is the cost picture for Enterprise Frontier Safeguards (EFS), Anthropic's beta Zero Data Retention option with customer-owned storage.